Marco keeps three Claude Code sessions open on one laptop: one builds a mobile app, one writes tests and one updates release notes. They pass notes to each other, but after roughly twenty notes they used to fall silent until he typed something, so he made a habit of dropping by to nudge them.

Updating Claude Code makes the nudging largely unnecessary. Version 2.1.323 (November 12, 2026) raised the number of messages that each of a user's sessions on the same machine can send the others without a prompt from the user, from about 20 to 100,000.

The same release changed Claude Desktop too. A session in its Code tab had been able to send 20 messages to the user's other sessions before waiting for the user to type again, and that limit also became 100,000. Marco checks his installed version with `claude --version`.